**Marketplace restrictions that also turn off plugins in skills folders**

Restricting where plugins may come from can have the effect of disabling plugin folders kept in `~/.claude/skills/` and in a project's `.claude/skills/`. Claude Code's managed settings refer to those folders with this entry:

```json
{ "source": "skills-dir" }
```

An administrator who builds an allowlist and leaves the entry out blocks the folders; that allowlist is `strictKnownMarketplaces`. Adding the entry to a block list has the same result; that list is `blockedMarketplaces`.